**Q: I deployed the Claude apps gateway on AWS with the Terraform example and now I want to tear it down. Is there something protecting the database and load balancer?**

Yes. The Terraform module in `examples/gateway/aws/terraform` of the anthropics/claude-code repository, which runs the Claude apps gateway on ECS Fargate, has a variable called `deletion_protection`. It defaults to `true` and applies to both the RDS instance and the Application Load Balancer (ALB), which blocks accidental deletion. The guard rails are tuned so that deleting something by mistake is hard while tearing down a greenfield deployment stays easy. When you actually intend to run `terraform destroy`, set the variable to `false` first:

```hcl
deletion_protection = false
```

Run `terraform apply` to record that change in state, then run `terraform destroy`.